**Which version and beta values go with credential archiving?**

*Hi! I'm new to vaults on the Claude API. I want to archive a credential, and someone told me it's a beta thing that needs special headers. What should I put in them?*

They're right that it's beta. Archive a Credential, `POST /v1/vaults/{vault_id}/credentials/{credential_id}/archive`, belongs to the Claude API's beta surface, and Anthropic's example requests send these two headers:

```bash
-H 'anthropic-version: 2026-10-21' \
-H 'anthropic-beta: managed-agents-2026-04-01'
```

Each value has its own date, so take care not to swap them: `2026-10-21` goes in `anthropic-version`, and `managed-agents-2026-04-01` goes in `anthropic-beta`. The same pair is used in the examples for `api.anthropic.com`, for Claude Platform on AWS, and for Google Cloud (Anthropic managed). Both headers are formally marked optional for this endpoint.